Update Bundle Credential, the beta Claude API endpoint for changing a Claude Tag Bundle credential, requires the secret in the request in two cases. The first is an update that lets the credential match requests that it did not match before. The second is an update that changes a setting in `auth`, the object that describes how the credential authenticates. A Bundle credential is a secret that the Bundle holds for an outside service.